**Q: I'm new to this and have a few Zoom Team Chat and chatbot samples open side by side. What should I actually be looking at to tell them apart?**

The Team Chat skill of the partner-built Zoom plugin, in Anthropic's knowledge-work-plugins repository, has a sample comparison that lists five things to compare. The first is the OAuth flow type and how tokens are handled. Second comes the approach to webhook signature verification. Third is support for rendering message cards. The fourth is the persistence model, which may be in-memory, a file or a database. The last is the local development strategy: a tunnel, mock events or replay fixtures.